On her laptop, Mei sees Claude flag its own type errors right after editing Rust files. When she runs a similar task in a Claude Code cloud session, those error summaries never show up, and she starts hunting for a broken setting.

Nothing is misconfigured. The error reports come from a code intelligence plugin, which connects Claude Code to a language server for one language. These plugins work in terminal sessions. In cloud sessions, Claude Code doesn't start plugin language servers, so Claude gets neither diagnostics nor code navigation there.

For work where Mei wants Claude to see type errors after its edits and to look up definitions by symbol, she should run `claude` in a terminal on her machine, where the `rust-analyzer-lsp` plugin and the `rust-analyzer` binary are installed.